**How a trace follows a request into the Claude API**

A parking-payments backend wants each Claude call tied to the checkout trace that triggered it, and a developer is about to attach trace identifiers to requests by hand.

The Anthropic SDK already does this. On every request it asks your application's OpenTelemetry propagator, the component that writes trace information into headers, to send the trace context to the API in headers such as `traceparent`. Since the SDK relies on your propagator, requests that lack `traceparent` mean the W3C trace context propagator still needs to be registered with OpenTelemetry.

The choice of propagator also decides what else travels. Baggage is a set of key-value pairs in the W3C `baggage` header. When the propagator writes baggage, the SDK passes it to the API as well. Registering only the W3C trace context propagator sends trace context with no baggage.